Two outcomes are worth recognizing when a managed identity workload, run on its own Azure resource, exchanges a Microsoft Entra token for Claude API access at `POST /v1/oauth/token`. A refusal says little: status `401`, type `authentication_error`, message `Authentication failed`. Acceptance comes back as `200` and proves that the Workload Identity Federation setup works. The response then reports the token's lifetime in seconds as `expires_in` and delivers an `access_token` prefixed with `sk-ant-oat01-`.